**Q: When a phone call from my Zoom Windows Meeting SDK app fails, can I tell whether the person hung up or simply never picked up?**

You can, because the phone error codes, whose names begin with `PhoneFailedReason_`, give those outcomes different numbers. A hang-up is 3, `PhoneFailedReason_User_Hangup`, and no answer is 5, `PhoneFailedReason_No_Answer`.

The Windows troubleshooting guide in the partner-built Zoom plugin (anthropics/knowledge-work-plugins, SDK v6.7.2.26830) defines the other codes in the 0–5 range this way: 0 `PhoneFailedReason_None` is the initial status, 1 `PhoneFailedReason_Busy` means the telephone service is busy, 2 `PhoneFailedReason_Not_Available` means the service is not available, and 4 `PhoneFailedReason_Other_Fail` covers any other failure.